Dana coordinates training at a clinic network whose Claude organization is set up with HIPAA readiness. She created an add-on for drafting training schedules and finds that she cannot pass it to a coworker, although a friend at another company does this on the same plan.

A default setting explains the difference. Anthropic's Claude changelog entry "You can now share plugins" states: "Skill sharing is off by default for organizations with HIPAA readiness or other regulated configurations." Sharing plugins with specific people follows the skill sharing setting, so it is off whenever skill sharing is off.

Being on a Team or Enterprise plan, where plugin sharing is generally available, is therefore not enough for Dana. Her organization's skill sharing setting has to be turned on, which also turns on plugin sharing with people.